A recipe app uses the Claude API with two tools: `web_search` for seasonal ideas, and a pantry lookup the developer wrote. Her code assumes every search comes back finished, with nothing left to handle. That held while search was the only tool, and she wants to know whether it still holds with two.

It does not hold in every case. `web_search` is a server tool, run on Anthropic's infrastructure, and its results normally arrive directly without execution handling. The pantry lookup is a client tool, run by her application. A response can call several tools at once, and when Claude puts a server tool in the same group of parallel tool calls as a client tool, the direct-results rule no longer applies.

She can ask for at most one tool call in each turn by sending `tool_choice={"type": "auto", "disable_parallel_tool_use": True}` with the request.